**Troubleshooting: three things that break after dropping a Claude model tier**

This entry covers Claude API applications moved to a cheaper tier. It assumes the precondition was met: effort (the setting that trades cost for intelligence) was swept on the original model and `low` passed the eval.

*Requests are rejected on the new model.* The likely cause is a parameter carried over from the old code. A cheaper tier may refuse the `thinking` configuration that the application already sends, and it may not accept the same effort levels. Confirm what the target tier supports, then adjust the request. This check belongs ahead of the switch.

*Eval scores fell and nobody knows whether the tier or the setting is to blame.* Look for a fixed effort level left in the configuration, such as the `low` that passed on the previous model. Defaults and supported ranges differ between Claude models, so the first measurement on a new tier is taken at that tier's own default. From there, lower effort one notch at a time and run the eval at each notch. Where the tier has no `effort` support, there is nothing to sweep: test it at its single default only.

*Conversations in progress got more expensive or lost their thread.* The deployment probably changed models inside live conversations. A mid-conversation switch cold-starts the prompt cache. In addition, where the new model cannot read the thinking blocks the old one produced, the conversation proceeds without that reasoning. Apply the new model to new conversations and let existing ones finish on the model they began with.

*No further tier is available.* This is not a fault. Model selection has no more savings to give at that point, and the report should state it.